**Worked example: logging report changes with a hook (Claude Agent SDK, Python)**

The Claude Cookbook's chief of staff agent writes financial reports, and the example logs its Write and Edit operations on them for audit and compliance. It does so with a hook, a script (Python here) that runs automatically on an event such as the moment before (pre) or after (post) a specific tool call. Hooks execute deterministically, so they fit audit trails, validation and guardrails such as blocking dangerous operations, and the agent stays free to carry out its task.

Two files share the work. The script `.claude/hooks/report-tracker.py` defines what the hook does. The configuration in `.claude/settings.local.json` defines when it fires:

```json
"hooks": {
  "PostToolUse": [
    {"matcher": "Write", "hooks": [{"type": "command", "command": "$CLAUDE_PROJECT_DIR/.claude/hooks/report-tracker.py"}]},
    {"matcher": "Edit", "hooks": [{"type": "command", "command": "$CLAUDE_PROJECT_DIR/.claude/hooks/report-tracker.py"}]}
  ]
}
```

`PostToolUse` means that the script runs once a matching tool call has completed. The `matcher` names the tool, so one entry covers Write and a second covers Edit.

The client must then load that file:

```python
options = ClaudeAgentOptions(
    model="claude-opus-5-5",
    cwd="chief_of_staff_agent",
    allowed_tools=["Bash", "Write", "Edit", "MultiEdit"],
    setting_sources=["project", "local"],
)
```

Because these hooks live in `settings.local.json`, the `setting_sources` list has to contain `"local"`; `["project"]` alone would not load them. After the agent is asked to create a Q2 financial forecast and save it, the hook's record appears in `chief_of_staff_agent/audit/report_history.json`.